Two tunnel clients run side by side for a while when a single Docker Compose host swaps its Claude Enterprise MCP tunnel over to a second Compose project without a gap. Before choosing that route, confirm that the tunnel sits under its tunnel client limit, since a tunnel that doesn't must be changed with a gap. After the new client starts, read its log and stop if `at capacity` appears:

```bash
docker compose -p "$NEW" logs tunnel-client
```

Here `NEW` holds the second project's name.